To show a reviewer the PDF or image that an eval case started from, placed above the first user turn in the full hill-climbing report viewer, the eval runner records it on the case's result row, not on a conversation turn. In the claude-api skill's workflow for improving a Claude app against an eval, that row is in `results.jsonl`, and the field to fill is the `attachments` list. For a PDF used as input to case 3, the row includes:

```json
"attachments": [
  {"kind":"pdf","ref":"baseline/inputs/case_3.pdf","alt":"source doc"}
]
```